Rafael received a long secret string from his infrastructure team with the note "use this for the AI proxy". He knows Claude Code reads credentials from more than one place and doesn't want to guess.

The proxy is an LLM gateway between Claude Code and the model provider, and the right place for its credential follows from the gateway team's wording:

- "Bearer token" or "Authorization header": set `ANTHROPIC_AUTH_TOKEN`.
- "API key" or "x-api-key": set `ANTHROPIC_API_KEY`.
- A credential that rotates or comes from a vault: use `apiKeyHelper`.

Rafael's note names no kind, so he uses the default choice, `ANTHROPIC_AUTH_TOKEN`:

```bash
export ANTHROPIC_AUTH_TOKEN=sk-gateway-key
```

He replaces the example value with his own string. A verification request, a one-token request sent directly to the gateway, then shows whether he needs to switch variables.